**How do I test whether caching helps latency on the Claude API without spending a whole eval run on it?**

Choose one representative request shape and time it cold, then cached, repeating the comparison. In a measured latency search this happens before the sweep over model, effort and thinking settings. If caching is kept, it joins the baseline, the reference setup that every other configuration is compared against.

One check remains. A timed single request shows seconds only, so caching must still meet the eval. When it was this search that turned caching on, the first pass (a run of configurations over the same tasks) carries one baseline without caching.